The Tone-by-Context Matrix in the Brand Voice plugin's brand-voice-enforcement skill combines three tone dimensions for each content type. Those dimensions are formality (how formal or casual the language is), energy (how much enthusiasm, urgency or dynamism it conveys) and technical depth (how much domain expertise or technical detail it includes). The skill describes the three as independent of one another.